**Since Claude Mythos 5.1 is only offered to verified organizations, I'm guessing its safety testing is written up somewhere apart from the regular Fable material. Right?**

It isn't kept apart. Claude Mythos 5.1's safety evaluations appear in the same system card as Claude Fable 5.1's. A system card is the Anthropic document that reports safety evaluations and deployment decisions, and this one covers both models, as the URL shows:

https://www.anthropic.com/claude-fable-5-1-mythos-5-1-system-card

You're right about access to the model itself. Claude Mythos 5.1 offers the same capabilities as Claude Fable 5.1, with the same specifications and pricing, only to organizations verified through Anthropic's verification programs, such as the Cyber Verification Program. For its safety results, though, open the joint card.